Reading the Activity Feed in Claude Enterprise takes two things. The Compliance API must be turned on, and the Enterprise Admin API key must hold `read:compliance_activities`. The requirement that the API be on applies equally to the other three Compliance API scopes, which are `read:compliance_user_data`, `read:compliance_org_data` and `delete:compliance_user_data`.